"Do nothing" becomes the highest-scoring strategy in an eval when the penalties for trying and stumbling outweigh the reward for eventually succeeding. Deductions for additional steps, incorrect tool calls or slow finishes can add up to that result, so their weights need examining alongside any partial credit. The warning comes from the audit checklist of the eval-audit-and-sweep skill, which Anthropic supplied for its "Picking the Right Model" workshop, where the check is titled "Partial credit and penalty structure."